From a shell, a developer can pull the events of a Managed Agents thread after setting three variables: `SESSION_ID` for the session, `THREAD_ID` for the thread and `ANTHROPIC_API_KEY` for authentication.

```bash
curl https://api.anthropic.com/v1/sessions/$SESSION_ID/threads/$THREAD_ID/events \
    -H 'anthropic-version: 2026-10-21' \
    -H 'anthropic-beta: managed-agents-2026-04-01' \
    -H "Authorization: Bearer $ANTHROPIC_API_KEY"
```

This curl command is a GET request to the Claude API's beta List Session Thread Events endpoint, with the key sent in the `Authorization` header.